**Q: A colleague told me that the allowed inference geography in Anthropic's beta Workspaces API is just a choice between global and US. Are those really the only two values?**

Your colleague is right. In the beta Workspaces API on the Claude platform, the type for an allowed inference geo is called `BetaAllowedInferenceGeo`, and it takes one of two string values, `"global"` or `"us"`:

```
BetaAllowedInferenceGeo = "global" or "us"
```

Both strings are written in lowercase, so the US value is `"us"`. No third value is listed for this type.